# Configuration review: a `gcp_access_token` entry on the self-hosted Agent Proxy

**Proposed change.** A team runs the self-hosted Agent Proxy for Claude Code. Its secrets file has an `identity: gcp_access_token` entry, which lets sessions call Google Cloud as the proxy's own identity. The author wants to add three hosts to the entry's `allowed_hosts`, the list of hosts the entry can be used with:

```text
www.googleapis.com
cloudcli.googleapis.com
geminicloudassist.googleapis.com
```

The author argues that the additions are safe because the proxy already runs with every type of best-effort cloud call block turned on:

```bash
SELF_HOSTED_AGENT_PROXY_BLOCK_DANGEROUS_CLOUD_CALLS=all
```

**Comment 1: remove `www.googleapis.com`.** This is a shared host that serves several Google APIs. Shared hosts don't belong in a `gcp_access_token` or `aws_credentials` entry.

**Comment 2: remove the other two hosts.** Both `cloudcli.googleapis.com` and `geminicloudassist.googleapis.com` are services that run commands as the caller, and here the caller is the proxy's identity.

**Comment 3: the variable doesn't change either answer.** The exclusions hold regardless of whether `SELF_HOSTED_AGENT_PROXY_BLOCK_DANGEROUS_CLOUD_CALLS` has a value. The same is true of the other excluded kinds: secret and key stores, identity services, and AWS CloudFormation. Please check the rest of the list for the first two, which have Google Cloud examples such as Secret Manager and IAM.

**Comment 4: `all` leaves gaps.** It turns on every type of block, yet most Compute Engine `GET` reads still go through with it set. The blocks are best effort, and the identity's Google Cloud roles are the limit to rely on.

**Decision.** Changes requested. None of the three hosts can be added.